**The "Local network access" setting in Claude Desktop**

"Local network access" is a per-site setting found in the menu of Claude Desktop's built-in browser. It holds the user's choice about whether a given site may reach the local network, meaning an app on the user's computer or a device on their network. That choice is made when an HTTPS site first tries to reach such an app or device, and it then stays in this setting for that site.